`dependencies`, `userConfig` and `channels` are optional top-level keys in a Claude Code plugin manifest (`plugin.json`). `dependencies` is an array of strings or objects naming plugins that must be enabled for this one to work. `userConfig` is an object defining values Claude Code prompts the user for when the plugin is enabled. `channels` is an array of objects declaring message channels the plugin provides, each bound to one of its MCP servers.

```json
{
  "name": "deploy-tools",
  "dependencies": ["secrets-vault"],
  "userConfig": {
    "api_token": {
      "type": "string",
      "title": "API token",
      "description": "Token for the deployment API",
      "sensitive": true
    }
  }
}
```